# Migration note: routing Bedrock-style calls through your own gateway in self-hosted Claude Managed Agents

Suppose that a self-hosted Claude Managed Agents server calls Amazon Bedrock directly today, and a platform team now wants the traffic to pass through its model gateway, a service that receives model calls from the server. Setting `inference.provider` to `gateway` turns on the gateway settings, which apply under no other provider. Four of them are required and have no default: `inference.gateway.url`, `inference.gateway.format`, `inference.gateway.model_map`, and `inference.credentials.supplier`.

```yaml
inference:
  provider: gateway
  gateway:
    url: https://llm.example.com/model/{model}/invoke
    format: bedrock-invoke
    streaming: true
    model_map:
      <model-id-that-agents-name>: "<id-that-the-gateway-expects>"
  credentials:
    supplier: env
    env:
      var: GATEWAY_KEY
```

**Format.** The team's gateway accepts `bedrock-invoke` requests. The two alternatives are `anthropic-messages` and `vertex-raw-predict`.

**URL.** For `bedrock-invoke`, the placeholder `{model}` shows the server where to put the model ID.

**Model map.** List each model ID that agents can name, paired with the gateway's own ID for it. No environment variable exists for this map, so it lives in the settings file. Put quotation marks around every value, as you do for `inference.headers`.

**Streaming.** Only `anthropic-messages` streams by default. The other formats start at `false`, so the example turns streaming on to get replies as the model produces them. The server then appends `-with-response-stream` to the URL, which gives `https://llm.example.com/model/{model}/invoke-with-response-stream` here.

On Docker Compose, the settings file is `compose.config.yaml`. After the edit, run `docker compose restart cma-server`, then confirm that `docker compose ps cma-server` shows `healthy`, because the restart succeeds even if the server can't start.